**The stakeholder-update skill: purpose and structure**

Anthropic's Product Management plugin, kept in the GitHub repository anthropics/knowledge-work-plugins, includes a skill called stakeholder-update. A skill is a set of written instructions that Claude follows for a task, and this one produces a status update fitted to its readers and to how often they hear from the team. The user invokes it as a slash command, with the update type and audience as the arguments:

```
/stakeholder-update $ARGUMENTS
```

The skill's description names four situations it is meant for: writing a weekly or monthly status for leadership, announcing a launch, escalating a risk or blocker, and translating one body of progress into exec-brief, engineering-detail or customer-facing versions.

Its instructions give Claude a workflow of five steps:

1. Determine the update type.
2. Determine the audience.
3. Pull context from connected tools.
4. Generate the update.
5. Review and deliver.

In the first step Claude is told to ask which of four types the user wants. A Weekly update runs on a regular cadence and reports progress, blockers and next steps. A Monthly update is a higher-level summary that brings in trends, milestones and strategic alignment. A Launch update announces a feature or product launch, with its details and impact. An Ad-hoc update is written once, for a specific situation such as an escalation, a pivot or a major decision.